**When the iteration cap is hit, does the agent get one last graded attempt?**

I set `max_iterations` to 5 on an outcome in Claude Managed Agents. A teammate says there's a bonus grading round after the limit, so we should wait for another verdict.

**Answer:** Another verdict won't come. When `span.outcome_evaluation_end` reports `result` as `max_iterations_reached`, no further evaluation runs. Your teammate may have seen the one final acknowledgment turn that follows this result. The session transitions to `idle` after that turn, and the grader (which scores work against your rubric) does not evaluate it. Code that waits for a later evaluation event on that outcome is waiting for nothing, so watch for `idle` instead. Outcomes are in beta, under the `managed-agents-2026-04-01` header.